# Troubleshooting: Analytics API totals don't match the Analytics page (Claude for Government)

**Symptom.** A total pulled from the Claude for Government Analytics API, the beta HTTP API for an organization's token usage and estimated cost, differs from a number on the Analytics page.

**First check.** Open the page's **Breakdown** tab and compare the same UTC days. That tab matches the API's totals. The page's other totals can differ, for the reasons below.

**Cause 1: seat tiers.** The API adds Anthropic-managed and self-managed tiers together, whereas the page's other totals show one kind at a time. Cost behaves differently from tokens here. The API's `amount` field reflects only self-managed tiers. For an agency that buys seats, usage on Anthropic-managed tiers is covered by the seat price and adds `0` to `amount`, although the token and request counts include it.

**Cause 2: cached input.** The API's `total_tokens` is all input and output, counting input written to the prompt cache (`cache_creation`, split into 5-minute and 1-hour writes) and input read from it (`cache_read_input_tokens`), along with `output_tokens`. Outside the **Breakdown** tab, the page's input tokens omit cached input. The comparable API field is `uncached_input_tokens`, which holds input that was neither read from nor written to the cache.

**Cause 3: time.** The page's other totals use your browser's time zone and take in the latest usage. The API reports periods in UTC.

**Cause 4: a shared billing account.** The **Credit burndown** chart, and the CSV file that goes with it, sum the spend of every organization on the billing account, leaving out deactivated organizations. A key from the organization admin portal reads only its own organization, so its cost total can differ from the chart when several organizations share the account.